**Q: Stuck on "Resource belongs to another organization" with the Anthropic provider. How do I get past it?**

The Anthropic Terraform provider raises this error, since version 0.2.0 (2026-12-15), when `organization_id` and the credentials have been changed to another organization. It stops `plan`, `apply` and `destroy` and leaves state as it was. There are two ways forward. If the switch was a mistake, go back to the first organization's credentials and `organization_id`. If you mean to work in the new organization, remove the resource from state with `terraform state rm`, and then create or import the resource in the new organization.